An event-catering planner has a lead agent that hands work to a menu specialist and a staffing specialist. The developer fixed the lead's region to the US and left the two specialists alone, expecting that to be enough.

Claude Managed Agents doesn't allow that mix. In a multiagent setup, the lead is the coordinator and the specialists are its roster members. Their `inference_geo` pins, which select the geography serving each agent's model requests, must be uniform. Either the coordinator and every roster member share one value, or all of them are unset. Pairing `"us"` with `"global"` is out, and so is pairing `"us"` with no pin.

To go with the US, all three agents carry the pin in their `model` object:

```json
{"id": "claude-opus-5-6", "inference_geo": "us"}
```

The alternative is removing the lead's pin, so requests follow the workspace's default inference geo.